`anthropic.BetaVaultCredentialUpdateParamsAuthUnion` is the Go SDK type of `Auth` when a credential in a Claude Managed Agents vault is rotated, for example after a token refresh. Its `OfMCPOAuth` variant points to an `anthropic.BetaManagedAgentsMCPOAuthUpdateParams` with the new wrapped `AccessToken`, a new `ExpiresAt`, and a `Refresh` value carrying the new wrapped `RefreshToken`. The request is sent by `client.Beta.Vaults.Credentials.Update`.

```go
_, err = client.Beta.Vaults.Credentials.Update(ctx, credential.ID, anthropic.BetaVaultCredentialUpdateParams{
    VaultID: vault.ID,
    Auth: anthropic.BetaVaultCredentialUpdateParamsAuthUnion{
        OfMCPOAuth: &anthropic.BetaManagedAgentsMCPOAuthUpdateParams{
            AccessToken: anthropic.String("xoxp-new-..."),
            ExpiresAt:   anthropic.Time(time.Date(2026, time.May, 15, 0, 0, 0, 0, time.UTC)),
            Refresh: anthropic.BetaManagedAgentsMCPOAuthRefreshUpdateParams{
                RefreshToken: anthropic.String("xoxe-1-new-..."),
            },
        },
    },
})
```